**My repo is a Claude Code plugin marketplace with several plugins in subfolders. When tagging one, do I need to tell `claude plugin tag` where `marketplace.json` is?**

No, the command locates it for you. The `[path]` argument of `claude plugin tag` is the plugin directory, and it defaults to the current directory when you leave it out. Starting from that directory, the command walks up the tree to a `.claude-plugin/marketplace.json` that lists the plugin, and uses that entry for its check that the marketplace and the plugin's `plugin.json` agree on the version.

From the root of the marketplace checkout, point it at the plugin folder:

```bash
claude plugin tag plugins/formatter
```

Alternatively, change into `plugins/formatter` and run `claude plugin tag` with no path.